A colleague tells Aiko, who develops the live chat widget for an online bicycle shop, that Claude requests can carry a setting for speed and that the response reports speed in its usage data. She looks through the Messages types in her PHP project, pinned to version 0.57.0 of the library, and finds neither.

Her version predates the feature by a few days. The Anthropic PHP SDK added the `speed` parameter and `usage.speed` to Messages in version 0.59.0, released on 2026-10-15. The first is a parameter that she sets on a Messages request. The second is a field within `usage`, which she can read when she logs each call.

Once Aiko raises her constraint on anthropics/anthropic-sdk-php to 0.59.0 or later, both `speed` and `usage.speed` are part of the SDK.